**Q: If I tell Claude to "roll up all our USDC" in TRES Finance, I'm expecting several rules and not one big one. Is that how it works?**

Yes, whenever more than one wallet, asset key, platform or direction is involved. USDC is an asset class, which can span many asset keys, while a TRES Finance rollup rule targets one key. The tres-rollup-rules skill in the TRES Finance plugin for Claude Code lets Claude first group by `asset__asset_class__symbol` to prioritize. It then requires expanding each promising class into its concrete keys and proposing one rule per (wallet, assetKey, platform, direction). The report surfaces sibling keys on the same wallet, so you see which variants each rule does and does not cover.